How can an engineering team use Claude Code to build crisis-support infrastructure and still leave the support itself entirely to people? Anthropic explored that question with William Bondurant, CTO of a small North American organization that serves survivors of sexual violence. The resulting customer Q&A appears in Anthropic's Beneficial Deployments category, and its subject is RAINN, the Rape, Abuse & Incest National Network.